Lena, a workshop facilitator, asked Claude in a chat to lay out a board for a planning session. The design is open next to the conversation, her Miro connector works, and yet she can't get the design over to Miro from that view. She is about to export an image and paste it in.

Sending a design to another app is available in Claude Desktop on third-party (3P) 20.10192.0 or later, but it doesn't work for a design that is open beside a chat without advanced file analysis. Lena can go to **Artifacts** in the sidebar, open the same design from there, click **Export**, and choose Miro under **Send to**.

This route solves only the chat case. Sending stays unavailable if an administrator set `artifactsConnectorsEnabled` to `false`, or if the organization is HIPAA-ready on the Enterprise Admin Console.